A choir director uses an arranging helper to split folk songs into four voice parts. Weeks after a rehearsal, she asks the developer whether the exchange that produced one alto line still exists or vanished when the work ended.

The helper runs on Claude Managed Agents (beta, header `managed-agents-2026-04-01`), where a session is a stateful resource. Its transcript persists until someone deletes it, so the exchange is still stored if nobody has removed it. The same holds for every abandoned draft: clearing those transcripts means deleting them.

Claude Managed Agents is not eligible for ZDR (zero data retention). There is exactly one exception, which is self-hosted Managed Agents under Legacy ZDR.